Claude Code is cited in Anthropic's Code Modernization Playbook as an example of an advanced agentic coding tool with deep codebase awareness. The playbook says tools like it can trace execution paths through multiple files and frameworks. It adds that they understand how changes propagate through systems and identify potential impacts before those impacts become problems.